**Aiming Claude Code instructions at only part of a repository**

Some conventions matter only for one area of a codebase, such as an API package in a monorepo. Claude Code offers two ways to scope instructions like that. You can place an instruction file next to the code it covers, which is a per-directory `CLAUDE.md`. You can also keep the instructions centrally and tie them to file paths, which is a path-scoped rule in `.claude/rules/`. Choosing between them comes down to where you want the file to live and when it should load.